**Q: How specific do the hypotheses need to be in a protocol built on the NIH/FDA template from Anthropic's clinical-trial-protocol skill?**

Section 9.1, "Statistical Hypotheses", asks for formal and testable null and alternative hypotheses covering the primary and key secondary endpoints. Two things must be specified. One is the type of comparison, for which the template gives superiority, equivalence or non-inferiority, and dose response as examples. The other is the time period for which each endpoint will be analyzed. The layout provides two headings to fill in, "Primary Efficacy Endpoint(s)" and "Secondary Efficacy Endpoint(s)", each followed by an `<Insert text>` placeholder.